Two identifiers come back on a response from Claude Platform on AWS. One is the AWS request ID, which that platform adds in the `x-amzn-requestid` header. The other is the standard Claude API identifier, a globally unique value such as `req_018EeWyXxfu5pfWkrYcMdjWG`, which belongs in any support message about that specific request. It arrives in the `request-id` response header.